A device in a trial may cause or be associated with a serious adverse effect on health or safety, a life-threatening problem or a death that the investigational plan or application, supplementary versions included, had not identified in nature, severity or degree of incidence. Such an event, like any other unanticipated serious device-associated problem relating to subjects' rights, safety or welfare, is an unanticipated adverse device effect under 21 CFR 812.3(s). FDA-Clinical-Protocol-Template.md, from the clinical-trial-protocol skill in anthropics/healthcare, says that for device protocols the unanticipated problem definition could include it.